**Glossary of builder methods for a new MCP OAuth credential (Java)**

Claude Managed Agents stores the OAuth tokens for an MCP server as a credential inside a vault. The Java SDK assembles that credential from three nested builders and sends it through the beta call `client.beta().vaults().credentials().create(vault.id(), params)`. The example uses Slack.

```java
var params = CredentialCreateParams.builder()
    .displayName("Alice's Slack")
    .auth(BetaManagedAgentsMcpOAuthCreateParams.builder()
        .mcpServerUrl("https://mcp.slack.com/mcp")
        .accessToken("xoxp-...")
        .expiresAt(OffsetDateTime.parse("2026-04-15T00:00:00Z"))
        .refresh(BetaManagedAgentsMcpOAuthRefreshParams.builder()
            .tokenEndpoint("https://slack.com/api/oauth.v2.access")
            .clientId("1234567890.0987654321")
            .scope("channels:read chat:write")
            .refreshToken("xoxe-1-...")
            .clientSecretPostTokenEndpointAuth("abc123...")
            .build())
        .build())
    .build();
var credential = client.beta().vaults().credentials().create(vault.id(), params);
```

**On `CredentialCreateParams`**

- `displayName` is the credential's label.
- `auth` receives the object built by `BetaManagedAgentsMcpOAuthCreateParams`.

**On `BetaManagedAgentsMcpOAuthCreateParams`**

- `mcpServerUrl` identifies the MCP server that the credential is for.
- `accessToken` carries the current OAuth access token.
- `expiresAt` takes a `java.time.OffsetDateTime`, built here with `OffsetDateTime.parse`. The update builder, `BetaManagedAgentsMcpOAuthUpdateParams`, expects the same type for its own `expiresAt`.
- `refresh` receives the innermost object.

**On `BetaManagedAgentsMcpOAuthRefreshParams`**

- `tokenEndpoint` is the provider's token URL.
- `clientId` is the OAuth client's ID.
- `scope` lists the scopes in a single string with a space between them, so two scopes are written `"channels:read chat:write"`.
- `refreshToken` carries the refresh token.
- `clientSecretPostTokenEndpointAuth` is where the OAuth client secret goes. Developers who look for the secret on the outer builders should look here, beside `clientId` and `tokenEndpoint`.